A wedding photographer sends booking agreements to couples. She has read that a certain Claude plugin tracks contract status, and she wonders whether it has anything for asking someone to sign or for calling off such a request.

The Signeasy plugin in the Claude marketplace lists three tools that concern signature requests:

```
signeasy_create_signature_request
signeasy_create_signature_request_preview
signeasy_cancel_request
```

Going by their names, the first creates a signature request, the second creates a preview of one, and the third cancels a request. The description on the Signeasy listing concentrates on checking contract status, recent activity and signer progress, so the tool list is where the photographer finds these create and cancel operations. They are three of the plugin's 24 tools, all of which carry the `signeasy_` prefix.